# Briefing: privilege warnings in the internal-investigation skill

**Subject.** The `internal-investigation` skill belongs to the Employment Counsel plugin (employment-legal) in Anthropic's claude-for-legal GitHub repository. It is the common framework for an internal investigation from intake to final memo, spanning the privileged investigation log, document processing with needle-finding, source coverage tracking, Q&A against the log, memo drafting and audience summaries. It attaches privilege warnings to this material at three points.

**Before files exist.** If there is any doubt that privilege applies, the skill says the attorney should resolve it before investigation files are created. Materials that carry an improper label can cause problems in discovery should privilege be challenged later.

**When files are labeled.** Every output opens with a work-product header, and the skill treats that header as important to include. It also says that the header only reflects the intended protection and does not establish privilege by itself. Actual privilege rests on whether the investigation is attorney-directed, why the documents were created, and how they are subsequently used or disclosed.

**When files are shared.** The investigation's privilege and confidentiality status passes to each log entry, memo draft, audience summary and document note. Distribution outside the privilege circle can waive privilege over the entire investigation. The skill gives three examples of risky distribution:

- forwarding to non-attorneys who are outside the investigation team
- cc'ing HR without scoping
- handing files to the business side

**Handling instructions.** The skill says to store these files where privileged materials live, to label them according to the work-product header, and to make every distribution decision deliberately.